Organization webhook endpoints (Claude API, beta) that already existed when the default workspace's customer-managed encryption key took effect keep each value under Anthropic's key until a request encrypts that value. Two requests complete the move:

```
POST /v1/organizations/webhooks/{webhook_endpoint_id}
POST /v1/organizations/webhooks/{webhook_endpoint_id}/regenerate_signing_secret
```

The first, an update, encrypts `name` and `description` with your key. The second replaces the signing secret and encrypts the new one; the old secret stops working immediately.